**Delivering two plugin catalogs by MDM or bootstrap server**

Suppose an organization keeps one set of plugins on GitHub and serves another as static files over HTTPS, and it manages Claude Desktop on 3P with MDM or a bootstrap server. Both catalogs, called plugin marketplaces, fit in a single JSON array:

```json
[
  {"source": "github", "repo": "acme-corp/claude-plugins", "ref": "a1b2c3d4e5f6a7b8c9d0e1f2a3b4c5d6e7f8a9b0", "credentialKind": "userGit", "installationPreference": "auto_install"},
  {"source": "url", "url": "https://plugins.acme.example.com/claude/marketplace.json", "credentialKind": "inferenceCredential", "installationPreference": "available"}
]
```

Each object says where a catalog lives, how to authenticate, and how its plugins reach users. The array is the value of `allowedPluginMarketplaces`. For a macOS profile or the Windows registry, it has to be string-encoded first.